**What URL does Claude Desktop call on our own gateway to show people their limits?**

*We route Claude Desktop through an in-house LLM gateway (not a Claude apps gateway). I want users to see how much of their budget they've spent. What endpoint do I build?*

Build `GET /api/oauth/usage` and serve it under the gateway's base URL. The path is appended to the full base URL, including any prefix. With a base URL of `https://llm-gateway.example.corp/claude`, Claude Desktop requests:

```
GET https://llm-gateway.example.corp/claude/api/oauth/usage
```

The limits you return appear under **Settings > Usage**. A Claude apps gateway with a spend limit needs none of this work. One exception applies to your setup: when users authenticate with a static API key or the `x-api-key` auth scheme, Claude Desktop never requests the limits.